Computer use and browser use are Claude API toolsets whose member tools load as one definition. For prompt caching, this means `cache_control: {"type": "ephemeral"}` is set on the toolset entry, and the resulting breakpoint falls after the toolset's definition. The marker isn't accepted in a member's `configs` entry, since the members are loaded together.